Giving a network appliance the ability to read both tunnel tokens and to send its own requests to your MCP servers is the price of one configuration for Claude Enterprise MCP tunnels. That configuration is inspecting all connections at a forward proxy that intercepts TLS. The tokens in question are the connect token and the setup token. The other available configuration is to exempt the tunnel client, `tunnel-client`, from interception. A team whose forward proxy intercepts TLS picks one of these two and asks the network team for the matching settings.